Uploading an image and getting asynchronous tasks are the actions named by two computer vision tools listed in the Claude marketplace. Their exact identifiers are `image_upload` and `async_tasks_get`. Neither name falls into the agent, annotation, auto-labeling or device groups that appear in the same tool list, which belongs to the Roboflow plugin for Claude.